**Bounding boxes on PDFs sent to Claude**

*I send PDFs straight to Claude and ask for table locations. I figured I could just convert the numbers using the page size. Is that safe?*

No. With the Claude API's PDF support, each page gets rasterized (converted to a pixel image) on the server, at dimensions outside your control. Any coordinates Claude returns therefore can't be mapped reliably back onto the page.

When position matters, do the rasterizing yourself. Render each page to an image, resize that image to the size Claude would process for your model's resolution tier, and upload it. Because your copy then matches what Claude works on, the returned pixel coordinates apply to it without conversion.